**Q: I'm having Claude build a connector to our ERP with the Claude for Manufacturing plugin. We only read data today, but we may want to write back next year. Can I just grant write access now?**

The plugin's custom-connector skill says no. Claude for Manufacturing is Anthropic's plugin in the claude-plugins-official repository, and the skill's reference file on credentials and failure modes tells Claude to give a connector the narrowest scope that does the job. Access stays read-only unless a write is genuinely required and has been approved. That approval has to cover a stated, current need. The file specifically rules out "might be useful later" as a reason, so a possible write next year doesn't qualify.